At a software vendor, the engineer who schedules patch rollouts has long assumed that a flaw takes months to become a working attack. He is asked whether that assumption still holds.

Anthropic's May 27, 2026 article "Zero Trust for AI agents" says it does not. In Anthropic's words, frontier AI models are "compressing the timeline between vulnerability and exploit from months to hours."

The article describes the speedup as working for both sides. Defenders who adopt these tools find and fix bugs faster. Attackers who adopt them move faster too, and so do attackers who simply wait for defenders to release patches and then reverse-engineer those patches into exploits. For the engineer, this means that, by Anthropic's account, a published patch is itself material that an attacker can work backward from.